**Claude Code VS Code extension changes in 2.1.257**

"Archive session" replaced "Delete session" in the Claude Code VS Code extension with version 2.1.257 (September 1, 2026). Archived sessions moved to a collapsible "Archived sessions" group at the bottom of the list, with an Unarchive action. The release added a model pill to the input footer, showing the current model and opening the model picker, which had an Effort row and a "More models" page. Output style selection, custom styles included, joined the command menu. Slash commands moved into a filterable "Slash commands" dialog, where picking one ran it.